**Q: A colleague told me there's a shorter FDA deadline, about a week, when a reaction is fatal or life-threatening. Is she right?**

She is. The FDA clinical protocol template in Anthropic's clinical-trial-protocol skill quotes 21 CFR 312.32(c)(2): "the sponsor must also notify FDA of any unexpected fatal or life-threatening suspected adverse reaction as soon as possible but in no case later than 7 calendar days after the sponsor's initial receipt of the information." The duty belongs to the sponsor and applies when the suspected adverse reaction is unexpected and either fatal or life-threatening. The 7 days are calendar days, counted from the sponsor's initial receipt of the information.